A platform engineer at a game studio runs an internal gateway that sits in front of the company's model traffic, and he wants requests from developers' terminal sessions to pass through it too. The setting he needs is **Inference provider** in the Enterprise Admin Console, under **Organization settings > Desktop 3P** on the **Connection** page. Once he selects the provider there and fills in the fields for that provider, Claude Code in the terminal sends its model requests to that provider or gateway. Two providers are exceptions to this behavior: Claude Platform on AWS, and Claude Models on Google Cloud (Anthropic managed). If the studio chose either of those, he shouldn't expect the field to route Claude Code's terminal requests in this way.